**Memo to whoever manages environment networking**

Subject: handling 403 tickets from agent sandboxes

Developers will forward you 403 errors from code that runs in `limited` cloud sandboxes, the restricted-network sandboxes in Claude Managed Agents (beta, header `managed-agents-2026-04-01`). Only some of those tickets are networking work.

**Tickets you can act on.** If the 403 names a blocked host, review which hosts the environment allows. That error is separate from the Claude API's sandbox restriction errors.

**Tickets to send back.** If the 403 carries a restriction message from the Claude API, the code has to change: the call must be made from outside the sandbox. Expect this one in particular, since its wording sends people to you:

```
Access restricted by network policy. Contact IT Administrator.
```

It is the general message for Claude API calls that are restricted with 403 and have no more specific text. The 400 counterpart starts with `Requests sent from a sandbox with restricted network access are not allowed to use this endpoint.` Adding entries to `allowed_hosts` (`allowedHosts` in Java and PHP, `AllowedHosts` in C# and Go) resolves neither, because the Claude API is what returns them.

**Requests to turn down.** A developer may ask you to switch the environment to `unrestricted` networking and quote an error whose last part suggests a sandbox with full or unrestricted network access. Do not make that switch to fix these errors. With `unrestricted` networking, whatever is inside the sandbox can get out. Ask the developer to move the Claude API calls out of the sandbox instead.